Picture a recurring job in Claude Managed Agents, such as a weekly report, whose webhook handler also has to tell multiagent threads apart. Features released on June 9, 2026 covered each need. To learn which multiagent thread triggered a `session.thread_*` webhook event, the handler could read `session_thread_id`. To start sessions on a cron schedule without operating a separate scheduler, the developer could use scheduled deployments.